The ad-manager skill in Anthropic's Small Business plugin gives Claude a rule for connector failures. If a TikTok call or a Zapier action fails, Claude is not to retry in a loop and not to stall. It should say the path is not available, switch to the CSV export path and keep going. The skill also forbids calling a platform with no native connector directly, since such a platform runs through a built Zapier connection or a CSV.